**Q: A workflow run is blocking my tools update. I've sent three interrupts in a row. How many does it take?**

No number of them will do it. In Claude Managed Agents (beta), a `user.interrupt` event doesn't end a workflow run, so the agent update keeps returning a 400 error afterward, even when the session shows `idle`.

Two things clear the block. You can send a `user.message` that asks the agent to stop its runs, or you can wait until every run has ended. "Every" includes paused runs, because a paused run is still open. Once no run is open and the session is `idle`, send your update to `tools` or `mcp_servers` again.